**Multiple images as input to Claude**

Multiple-image input lets Claude accept several pictures in one prompt and reason over them at once. The Claude Cookbook vision notebook (published May 8, 2024), running `claude-opus-5-5` through the Messages API and the Python SDK, shows the layout: several `image` content blocks sit in the `content` list of the same `user` message, and one `text` block with the question follows them. In this example, `first_b64` and `second_b64` are base64 strings of two PNG files.

```python
from anthropic import Anthropic

client = Anthropic()

message_list = [
    {
        "role": "user",
        "content": [
            {"type": "image", "source": {"type": "base64", "media_type": "image/png", "data": first_b64}},
            {"type": "image", "source": {"type": "base64", "media_type": "image/png", "data": second_b64}},
            {"type": "text", "text": "Output the name of the restaurant and the total."},
        ],
    }
]
response = client.messages.create(model="claude-opus-5-5", max_tokens=2048, messages=message_list)
```